**Q: Long agent run on a message thread with the `compact_20260112` edit, and a background async call hasn't finished at the `compaction` block. What does my next request look like?**

It goes out without `thread`. This applies to a Messages API message thread (beta header `message-threads-2026-08-12`) that sends `compact_20260112` in the one form of threshold compaction allowed on a thread. When an async tool call is still running at a `compaction` block, build the request like this:

- Send the full conversation and omit the `thread` field.
- Keep sending the `compact_20260112` edit.
- Keep the messages that came before the block, and pass the `compaction` block back after them.

Stay off threads until a later `compaction` block has a summary and no call is running at it. The docs page Compaction at a token threshold gives the steps under "When an async tool call is still running".